A craft brewery's production assistant waits on fermentation readings that take a while to compile. When they land, the code builds one message: the brewer's latest remark, then the readings. That request fails every time.

Compiling the readings is an async tool call on the Claude Messages API, first answered with `status: "running"` and later finished by a late result, meaning a further `tool_result` for the same call. The failing `content` was:

```json
[
  {"type": "text", "text": "Tank 4 smells fine."},
  {"type": "tool_result", "tool_use_id": "READINGS_CALL_ID", "status": "completed", "content": "Gravity is stable."}
]
```

Text ahead of a late result returns the 400 error `` `tool_result` blocks must come before other content ``. Swapping the order within the same `user` message resolves it, and nothing has to be removed:

```json
[
  {"type": "tool_result", "tool_use_id": "READINGS_CALL_ID", "status": "completed", "content": "Gravity is stable."},
  {"type": "text", "text": "Tank 4 smells fine."}
]
```